**Direct-message storage in Claude Tag**

A direct-message conversation with Claude in Slack, through Claude Tag, gets the same treatment on Anthropic's side as a channel thread. It is recorded as a session with a transcript, which is the record of that conversation's work, and Claude's notes for that conversation are stored alongside it. The welcome message counts too. When a member opens a direct message with Claude for the first time, Claude writes a welcome suggesting channels based on the member's recent public-channel activity, and that welcome runs as a short session stored like any other.